**Owner and Primary Owner: adding a tunneled connector**

Owner and Primary Owner are the Claude Enterprise roles that add the connector for an MCP server reached through an MCP tunnel. The connector form includes **Tunnel OAuth configuration**, a setting that holds the OAuth endpoint URLs. Use it with one of two client types: dynamic client registration or your own OAuth client. As soon as the Owner turns the setting on, the form selects **Your own OAuth client**.